A 1.x pin for `anthropic`, the requirement that fixes which Claude API Python SDK version a project installs, is written only after a 1.x release is confirmed as published. The newest 1.x found is the version to use. If none exists, the upgrade stops, because the requirement could not be installed. If the check is impossible, for example with no network, the fallback is this specifier, reported as unverified:

```text
>=1,<2
```